**I'm the Organization Admin. Is creating the storage bucket for Enterprise Frontier Safeguards my job too?**

That task belongs to the cloud admin role. For Enterprise Frontier Safeguards (EFS, in beta) on Claude Models on Google Cloud (Anthropic managed), the duties split three ways:

- **Cloud admin:** takes a setup file from the Claude Console and runs it. The file creates the Google Cloud Storage bucket plus a key, and grants Anthropic access.
- **Organization Admin:** works in the Claude Console to connect that bucket, switch EFS on workspace by workspace, and attach a key if there is one.
- **Reviewers:** go through Safety Cases once setup is done.

So line up a cloud admin first, since you need a bucket to connect.